Scrolling through a forty-file pull request to collect Claude's scattered comments, Fatima started copying them into a spreadsheet so she could rank them. A single list already exists.

Code Review, the managed service in which Claude reviews GitHub pull requests, gathers its findings in its check run. Fatima opens the pull request's **Checks** tab and selects **Claude Code Review**. The findings appear in one table sorted by severity, with the columns Severity, File:Line and Issue:

| Severity | File:Line | Issue |
| - | - | - |
| 🔴 Important | `src/auth/session.ts:142` | Token refresh races with logout, leaving stale sessions active |
| 🟡 Nit | `src/auth/session.ts:88` | `parseExpiry` silently returns 0 on malformed input |

The table also lists any finding whose inline comment GitHub rejected, which her spreadsheet of comments would have missed.